Output tokens, reported by the Claude Messages API as `usage.output_tokens`, were recorded at each effort level in an example sweep by Anthropic. Effort sets how many tokens Claude spends on a response. These ranges come from three runs of one prompt on Claude Opus 5.5:

| Effort level | Output tokens |
| --- | --- |
| `low` | 468–495 |
| `medium` | 540–569 |
| `high` | 450–578 |
| `xhigh` | 655–722 |
| `max` | 3,352–6,835 |

Another prompt or another model will give its own counts.